**Security review question: what stops agent-written scripts from reading API tokens?**

*Our agent in Claude Managed Agents writes and runs its own code. Where do vault credentials actually live while it runs?*

They stay outside the session's sandbox. A vault is the credential store that Anthropic manages for you, and Anthropic-side proxies add its credentials only after a request has left the sandbox. Code running inside, including scripts the agent wrote itself, has nothing to read, and that holds even under prompt injection.

One gap belongs in your review: responses come back into the sandbox unredacted. If a service returns the credential, as an endpoint that echoes request headers would, sandbox code can see it. Allow only hosts that you trust.